**Questions and answers: inheriting a codebase that calls Claude on Google Cloud**

*The code creates a client called `AnthropicVertex`. What does that tell me?*

It identifies the service. Google Cloud has two Claude services, and the SDK client name separates them. Names containing Vertex belong to Claude Models on Google Cloud (Google managed), where Google operates Claude in Agent Platform, previously known as Vertex AI. Had the name contained GoogleCloud, the code would be using the Anthropic managed service.

*Can I confirm that without reading the code?*

Request URLs give another sign. Google managed traffic is addressed to an Agent Platform host, and the URL path contains `.../publishers/anthropic/models/{model}`.

*Who sends the bill, and what is the usage called?*

On the Google managed service, Google Cloud does the billing, and it bills the usage as Agent Platform usage.

*I'd like to use Claude Code on this repository through the same project. Is that billed differently?*

No. What you send from Claude Code through the project is billed by Google Cloud as Agent Platform usage, and the same holds for Claude Desktop.

*What will Claude Code ask me for when I connect it?*

It needs your Google Cloud project ID and a region, and `global` is one region value you can give. Claude Desktop requests the identical pair. Connecting either app comes after the project has been prepared and your own account has been given access.